Notification messages

Notification messages in the Model Context Protocol (MCP) are one-way messages that inform the other side about events. They do not require a response, unlike request-result messages, which always come in pairs. Examples are the Progress Notification, the Logging Message Notification, the Tool List Changed Notification and the Resource Updated Notification. Servers broadcast notifications, and clients might send them as well.